**Surely a sandboxed command in Claude Code can't see my SSH keys or AWS credentials. That's what a sandbox is for, isn't it?**

By default it can. The Claude Code sandbox keeps sandboxed commands away from paths named in `Read` deny rules by default, but otherwise they can read most of the machine, `~/.ssh` and `~/.aws/credentials` included. If your deny rules name only `.env` files and `./secrets`, those credentials stay readable. Add a `sandbox.credentials` block, shown here as it appears in admin-deployed managed settings:

```json
{
  "sandbox": {
    "enabled": true,
    "credentials": {
      "files": [
        { "path": "~/.ssh", "mode": "deny" },
        { "path": "~/.aws/credentials", "mode": "deny" }
      ],
      "envVars": [ { "name": "GITHUB_TOKEN", "mode": "deny" } ]
    }
  }
}
```

This denies reads of the listed files and strips the listed secrets, here `GITHUB_TOKEN`, from the environment of sandboxed commands.